**How do I keep the first few calls out of my load test results?**

I'd like my MCP server to get some traffic before the measurement begins, without those early calls affecting the percentiles. Does the MCP Inspector support that?

Use `--load-warmup <sec>`. The Inspector runs for that many seconds first, using the same concurrency and rate as the main run, and it leaves those calls out of every figure. As with all `--load-*` flags, it requires `--load`. For a 1-second warm-up:

```bash
mcp-inspector --cli <server> --method tools/call --tool-name search \
  --tool-arg query=mcp --load --load-duration 30 --load-warmup 1
```

The web client's load test panel has a warm-up setting too.